An entry's `limits[]`, in a workspace listing made with `include_inherited=true` through Claude's Rate Limits API (Admin API), has exactly one item per limiter type. The types covered are those for which the organization has a value on that rate limit group, together with any type the workspace overrides. Where the workspace has stored an override, the item shows it. Where it hasn't, the item shows the organization's value.